Before shipping an admin panel for a podcast show-notes generator, a product engineer wants to know which controls should carry a warning when editors touch them during a long Claude API conversation.

The relevant feature is prompt caching, where a request that matches the cached prefix pays the cheap read price and a mismatch pays to write again. Changes that invalidate the cache include these:

- a different `effort` value
- a different thinking configuration
- a different `speed` setting
- an edited system prompt
- an edited tool definition

Switching the output format through structured outputs also invalidates the cache for that conversation. These are examples, and the prompt caching documentation lists the invalidating changes. For two of them there is a cache-preserving form where the model supports it: mid-conversation system messages, and per-message effort, which is in beta.